A 3 to 4% lift in first-conversation conversion followed a model change at a chronic illness app, because new users got to a moment of value sooner. The switch was from Claude Sonnet to Claude Opus, and the company that reported the result was Juno, whose voice and text health agents run on Claude. The figure appears in Anthropic's customer case study and applies to the first conversation.